With an API call half written, a developer at a hotel group is ready to push management agreements through Claude and see what comes back. The legal team has already agreed that summarization suits the job, so writing code looks like the next move.

Two preparation steps come first when building legal summarization with Claude. The first is determining which details the summaries should extract. A document has no single correct summary, and without clear direction Claude can find it difficult to decide what to include. The second is establishing success criteria, the standards used to judge summary quality. Candidates include factual correctness, legal precision, conciseness, consistency, readability, and bias and fairness.

The developer pauses the code and meets with the hotel group's lawyers. They leave with two lists: the terms each agreement summary must cover and the criteria reviewers will apply.